Back from a meeting, a researcher wonders whether Claude is still working from her full conversation or from a shortened version. She uses Claude Code in three places and wants to know what to look for in each.

Idle compaction, which replaces a long conversation you've left alone with a summary, always leaves a notice. In the terminal, it is a line that starts with `Compacted while idle, before the prompt cache expired`. In the VS Code chat panel, the notice includes the words `a summary written while you were away`. The desktop app shows that same notice inside a row whose label includes `Claude Code notice`; if the row or its text isn't visible, switching to the Verbose view mode reveals it. Any of these tells her that her next message sends the summary.